Some test cloud accounts run a cleanup job, so ask the team that manages yours before placing an Amazon S3 bucket for Sealed Safety Data there. Losing any one of the bucket, its encryption key, or the roles Anthropic uses for access is enough to make the bucket stop working. Having no such deleting automation is a prerequisite for customer-owned storage in Anthropic's Enterprise Frontier Safeguards (EFS, beta).